**Onboarding conversation: counting the documents for a mixed set of Claude models**

Priya had a list of nine Claude models and asked Tomas how many system cards she needed to open. He explained that a system card is Anthropic's detailed documentation of a Claude model, and that some cards cover two models.

"First on my list are Claude Opus 5 and Claude Sonnet 5," she said.

"That makes two documents," Tomas replied. "Opus 5 is at https://www.anthropic.com/claude-opus-5-system-card, and Sonnet 5 is at https://www.anthropic.com/claude-sonnet-5-system-card."

"So Claude Opus 5.6 and Claude Sonnet 5.6 would be two more?"

"Only one more. Those two appear together in the Claude Opus 5.6 and Sonnet 5.6 System Card, at https://www.anthropic.com/document/claude-opus-5-6-sonnet-5-6-system-card."

Priya moved on to Claude Fable 5, Claude Mythos 5, Claude Fable 5.1 and Claude Mythos 5.1. Tomas said that those four models take two cards, divided by version. Fable 5 and Mythos 5 are in https://www.anthropic.com/claude-fable-5-mythos-5-system-card, and Fable 5.1 and Mythos 5.1 are in https://www.anthropic.com/claude-fable-5-1-mythos-5-1-system-card.

"The ninth is Claude Mythos Preview. Which Fable model is it paired with?"

"None. Mythos Preview has a system card of its own, at https://www.anthropic.com/claude-mythos-preview-system-card."

She added them up: two for Opus 5 and Sonnet 5, one for the 5.6 pair, two for the Fable and Mythos pairs, and one for Mythos Preview. Nine models came to six documents.